**Q: Quick check: is `requests_per_minute` a real limiter type in the Claude API's org rate limits? And what else might turn up in that field?**

It is. The Claude API's organization Rate Limits reference gives two example values for the `type` field of the `OrganizationRateLimitValue` object, the string field that identifies the limiter type:

- `requests_per_minute`
- `input_tokens_per_minute_cache_aware`

The reference introduces these two with the words "for example", so they illustrate the field and are not presented as a full list of limiter types. Whichever limiter type appears in `type`, the same object's `value` field, a number, carries the configured limit value for it.